The `skills.store` setting and a dynamic workflow run are the two triggers that make self-hosted Claude Managed Agents 0.18.0 and earlier refuse a database. The setting counts once all of your servers have had it at the same time, and removing it afterward doesn't undo the effect. The run counts as soon as an agent starts it, whether it succeeds or fails. After either trigger, a rollback to those releases has to restore the database backup, which discards everything written since the backup started.